**We scrub our prompt text carefully. Is that the only place where PHI can reach the Claude API?**

Prompts are only one place. Protected health information (PHI) includes any individually identifiable health information, and in Claude API usage it typically appears in three areas: message content (your prompts and also Claude's responses), attached files such as images and PDFs, and file names or metadata associated with message content. A PDF whose file name identifies a patient and a condition is an easy case to overlook.

Some fields are not expected to contain PHI under Anthropic's Business Associate Agreement (BAA): workspace names, user information (name, email, phone number), billing data, and support tickets.